**Placeholders and categories in the design plugin**

Anthropic's knowledge-work-plugins repository on GitHub contains a design plugin, built primarily for Cowork, Anthropic's agentic desktop application, and also usable in Claude Code. The plugin reaches outside tools through MCP servers, and its CONNECTORS.md file explains how the plugin's files refer to those tools.

The convention is a placeholder of the form `~~category`. Wherever it appears in a plugin file, it stands for whatever tool the user has connected in that category. The placeholder `~~design tool`, for instance, might mean Figma, Sketch or any other design tool that has an MCP server.

CONNECTORS.md calls plugins "tool-agnostic". They describe a workflow in terms of categories, such as design tool, project tracker and user feedback, and not in terms of specific products. A configuration file named `.mcp.json` pre-configures specific MCP servers, but any MCP server in the same category works.

Six categories are defined for the design plugin, each with its own placeholder:

- chat, written `~~chat`
- design tool, written `~~design tool`
- knowledge base, written `~~knowledge base`
- project tracker, written `~~project tracker`
- user feedback, written `~~user feedback`
- product analytics, written `~~product analytics`

The design tool category shows how a placeholder and a pre-configured server fit together. Figma is the included server for `~~design tool`, while Sketch, Adobe XD and Framer are named as other options. A plugin file that says `~~design tool` therefore refers to Figma for a user who connects Figma, and to Framer for a user who connects a Framer MCP server.